A payments team has grouped Claude's access to its billing repository under one name and attached it in many places in Slack. A developer wants a complete printout of those places without writing his own paging loop.

That group is a Bundle, a named set of access in Claude Tag, and its attachments to channels and workspaces are its targets. The Claude Tag API (beta, Claude Enterprise organizations only) lists them when given the Bundle's `capp_` ID. In Python, with an Enterprise Admin API key in `ANTHROPIC_API_KEY`:

```python
client = anthropic.Anthropic()

targets = client.beta.organization.claude_tag.bundles.targets.list(
    "capp_011CZkZjLP1cWxj5EtMmdgbq"
)

for target in targets:
    print(f"{target.id}: {target.type}")
```

The list is paginated: a response holds its targets in `data` and has a `next_page` field. Iterating over the result in the Python SDK fetches more pages automatically as needed, so the `for` loop reaches every target.